An hour after sharing the schedule for a client's wedding, an event planner spots a wrong start time. She also wishes the page weren't open to anyone who happens to have the address. Because she hosted the schedule with Docfarm, a plugin in the Claude marketplace, both problems have a listed fix. Docfarm lets users edit a hosted document inside Claude to push live updates instantly, so she corrects the time in her Claude chat and the live page changes. For access, Docfarm offers two forms of protection: setting a password on the document, or requiring reader names. A password suits her wish to limit who can open the schedule, while required names identify the people reading it.